At month end, Priya, the finance lead at an online furniture shop, puts three sets of numbers next to each other. Pinterest reports one figure for sales driven by ads, the GA4 analytics report shows another, and the shop's order totals show a third. She needs to understand how they relate.

Reconciling these figures is the job of pinterest-ads-attribution, a skill in the Pinterest Ads Optimizer - Automations.app plugin from the Claude marketplace on claude.com. It reconciles Pinterest Ads conversion and revenue reporting with GA4 or with aggregate order data, so Priya can compare against either one.

She adds the plugin with "Add to Claude" on its listing and turns to pinterest-ads-attribution. Like the plugin's other skills, 12 in total, it is read-only.